**Q: Our tool definitions and system prompt are huge. When a thinking block gets discarded server-side, do we pay to write all of that again?**

You don't. Claude API prompt caching has three tiers, rendered in the order tools, system, messages. A thinking block that the API drops on a request leaves the tools cache and the system cache intact. Only the messages cache is affected, and it changes from the dropped block's position onward. A drop can happen, for example, when you replay a block to a model that can't read it, or through a history-editing-check `drop_block`. No cache-preserving form avoids that messages-tier loss once the drop occurs. Blocks that the receiving model can read, passed back unchanged, keep the cache intact.